**A newly added server tool that never shows up**

A remote Model Context Protocol (MCP) server gained a tool yesterday, yet Claude API requests through the MCP connector (beta) don't include it, and responses carry no `mcp_tool_listing` block for that server. Both signs fit a pinned list. With `mcp-client-2026-09-15` or `mcp-client-2026-11-21`, the API skips asking a server whose list was supplied in the request, and the toolset holds only the supplied entries. Settings in `default_config` and `configs` still act on those entries. The place to look is the `tools` array of that server's `mcp_toolset`.